**I edited hook settings inside a worktree session I started from the desktop app, and Claude Code ignores them. Where is it reading config from?**

It reads from the main checkout's root. In a worktree session started from the desktop app, Claude Code takes project configuration from that folder, including settings, hooks, skills, agents, commands, and `.mcp.json` servers. Hook commands also run in that folder, and the `${CLAUDE_PROJECT_DIR}` variable points at it. Make your hook changes in the main checkout.

Not every desktop worktree session works this way. Some read project configuration and run hook commands in the worktree, one example being an SSH session opened on a subfolder of the repository. In those sessions, `${CLAUDE_PROJECT_DIR}` points at the worktree.